To have a Costco DCF model graded against criteria saved in `/tmp/rubric.md`, upload that file, open a Claude Managed Agents (beta) session, and point the goal at the returned file ID. Creating the session does not create the agent or the environment, so both need to be set up first. In the Python SDK, with `client` as an `Anthropic()` instance, the sequence ends in a `user.define_outcome` event:

```python
rubric = client.files.upload(file=Path("/tmp/rubric.md"))
session = client.beta.sessions.create(
    agent=agent.id,
    environment_id=environment.id,
    title="Financial analysis on Costco",
)
outcome_event = {
    "type": "user.define_outcome",
    "description": "Build a DCF model for Costco in .xlsx",
    "rubric": {"type": "file", "file_id": rubric.id},
    "max_iterations": 5,
}
client.beta.sessions.events.send(session_id=session.id, events=[outcome_event])
```